**Reading the cause of a failed Claude Desktop policy check on the collector**

Seeing `sent_rules` in a Claude Desktop policy event points to missing permission rules, and `sent_sandbox` points to missing sandbox settings. A value of `settings_unanswered` means that Claude Code gave no account of the settings it applies. Only the first kind of missing limit is described, in a single word, so other kinds may be absent too. Claude Desktop 19.28495.1 or later supplies this word in the `why` attribute of the `desktop_local_policy_check_failed` event.